# Output format instructions for code-generating prompts

Output format instructions are lines in a prompt that state exactly what form the response should take. For a Claude API prompt evaluated with code-based grading, which checks format and syntax of generated code, making these instructions more specific is a way to get better results. Two instructions from the Claude Academy course Building with the Claude API name the allowed code types and rule out surrounding text:

```
* Respond only with Python, JSON, or a plain Regex
* Do not add any comments or commentary or explanation
```